A teammate tells Marco, a backend developer, that someone recently added a credential to their Claude Tag Bundle. Marco wants to find that entry, and he also hopes to copy its token for a local test.

The beta List Bundle Credentials endpoint of the Claude API, `GET /v1/organizations/claude_tag/bundles/{bundle_id}/credentials`, solves the first half. It orders a Bundle's credentials newest first by `created_at`, so the most recently created credential sits at the top of the `data` array on the first page, and Marco needs no sorting code of his own.

The second half will not work. List Bundle Credentials never returns a secret, so the token is not in the response. Marco can confirm that the credential exists and see when it was created, but he has to obtain the token's value somewhere else.